**Troubleshooting: a Message Batch request has no message**

*Symptom.* A batch submitted to the Claude Message Batches API has ended, but some of its Messages requests produced no message.

*Diagnosis.* Look at the type of each result. Only `succeeded` includes a message result, and the other three types each point to a different cause.

| Type | What happened | Billed? |
| --- | --- | --- |
| `errored` | The request ran into an error, for example an invalid request or an internal server error, and no message was created. | No |
| `canceled` | A user canceled the batch before this request went to the model. | No |
| `expired` | The batch hit its 24-hour expiration before this request went to the model. | No |

*Fix for `errored` results.* The result's `result.error` holds the standard API error shape, and the error type inside it determines your next move. With `invalid_request_error`, correct the request body before sending it again. Any other type, such as a server error, can be retried as it stands. In the Anthropic Python SDK, the type sits at `result.result.error.error.type`:

```python
import anthropic

client = anthropic.Anthropic()

for result in client.messages.batches.results(
    "msgbatch_01HkcTjaV5uDC8jWR4ZsDV8d",
):
    if result.result.type == "errored":
        if result.result.error.error.type == "invalid_request_error":
            print(f"Fix the body of {result.custom_id}")
        else:
            print(f"Retry {result.custom_id}")
```

Here `custom_id` is the identifier you assigned to the request when building the batch, which lets you find the original parameters to fix or resend.